# Troubleshooting: creating a Skill fails on Claude Platform on AWS

**Symptom:** A request to the beta Create Skill endpoint (`POST /v1/skills`) returns an error in place of the new Skill.

**Check 1: compare your request with a correct one.** On Claude Platform on AWS it looks like this:

```bash
curl https://aws-external-anthropic.$AWS_REGION.api.aws/v1/skills \
    -H 'Content-Type: multipart/form-data' \
    -H 'anthropic-version: 2026-10-21' \
    -H "Authorization: Bearer $ANTHROPIC_AWS_API_KEY" \
    -H "anthropic-workspace-id: $ANTHROPIC_AWS_WORKSPACE_ID" \
    -F 'files[]=@/path/to/file'
```

Confirm that `AWS_REGION`, `ANTHROPIC_AWS_API_KEY` and `ANTHROPIC_AWS_WORKSPACE_ID` are set in your shell.

**Check 2: verify header names and types.** The endpoint's optional headers are `anthropic-version` and `anthropic-workspace-id`, both strings, and `anthropic-beta`, an array of AnthropicBeta values.

**Check 3: inspect the upload.** Two rules apply to `files[]`. Every file has to share the same top-level directory, and the upload has to include a `SKILL.md` file at that directory's root. A `SKILL.md` that exists only in a subdirectory does not meet the second rule.

**Check 4: look for a specific error code.** The response body holds it at `error.details.error_code`. Create Skill defines six:

| `error_code` | HTTP status |
|---|---|
| `claude_code_key_creator_not_member` | 400 |
| `cmek_key_disabled` | 400 |
| `cmek_key_network_blocked` | 400 |
| `organization_on_hold` | 400 |
| `storage_quota_exceeded` | 400 |
| `cmek_context_unavailable` | 503 |

Five codes share status 400, so the status alone does not distinguish them. If none of the six appears, the failure may be one of the general HTTP errors, which any API method can return.